**`waypoints/02_sample_size_calculation.json`**

`waypoints/02_sample_size_calculation.json` is the output file of the sample size script in the clinical-trial-protocol skill, found in Anthropic's life-sciences repository. If the script succeeds, Claude is told to read it and extract the endpoint type, the sample size per arm (`n_per_arm`), the total sample size (`n_total`) and the sample size adjusted for dropout. Claude also extracts every input assumption: effect_size and std_dev or p1/p2, together with alpha, power and dropout.